**`CLAUDE_CODE_PROPAGATE_TRACEPARENT`**

`CLAUDE_CODE_PROPAGATE_TRACEPARENT`, set to `1`, makes Claude Code propagate W3C trace context when `ANTHROPIC_BASE_URL` points at a custom proxy. It relates to Claude Code's traces feature, which is in beta. While tracing is active, Claude Code attaches the `traceparent` header to model requests from your conversation and subagents, and to `http` and `sse` MCP (Model Context Protocol) requests. Under those same conditions, some local commands, such as Bash, PowerShell, and hook commands, receive a `TRACEPARENT` environment variable.

```bash
export CLAUDE_CODE_PROPAGATE_TRACEPARENT="1"
claude
```